**Design Note: Architecture for a Weekly Report Feature on the Claude API**

*Context.* The feature takes a set of meeting notes and produces a weekly status report. Applications built on Claude commonly face a choice between two architectures, each with distinct strengths and costs. A workflow runs a series of Claude calls that the developer has defined beforehand. An agent lets Claude plan its own use of a set of basic tools.

*Decision.* We will build a workflow with three steps: extract decisions from the notes, group them by project, and draft the report.

*Reasons.* The process is well defined and its sequence is the same every week. Workflows are the better match for specific problems of this kind, and they execute more predictably and reliably than agents. Most production applications need that reliability and predictability, and this one is no exception. Agents fit a different scenario, where exact requirements can't be predetermined and user requests are varied, unpredictable and in need of creative problem-solving. Nothing in this feature matches that description.

*Costs we accept.*

- A workflow takes more upfront planning and design work than an agent, so the schedule includes time to specify each step.
- It is dedicated to one type of task and is far less flexible. It won't serve unrelated requests.
- The exact inputs to the flow have to be known, which generally constrains the user experience. Users will submit meeting notes and nothing else.

*Revisit if* users begin bringing open-ended requests whose steps we can't define in advance.